**`json`, `jsonschema` and `jsonschema_description` tags on Go tool inputs**

`json:"..."`, `jsonschema:"..."` and `jsonschema_description:"..."` are the struct tags used on input structs for the Claude Go SDK's tool runner (beta), the helper that runs tools Claude calls. The first names the field. The second holds comma-separated settings such as `required`, `enum=celsius` and `description=Temperature unit`. The third is a separate place for a description, which Anthropic's example uses for the location field.

```go
type GetWeatherInput struct {
	Location string `json:"location" jsonschema:"required" jsonschema_description:"The city and state, for example, San Francisco, CA"`
	Unit     string `json:"unit,omitempty" jsonschema:"enum=celsius,enum=fahrenheit,description=Temperature unit"`
}
```